Marcus, a paralegal new to patent work, is handed a stack of engineers' invention write-ups. He wants each one checked against the same list of issues, with results he can scan quickly.

The `invention-intake` skill in Anthropic's ip-legal plugin, published in the anthropics/claude-for-legal repository, applies a fixed set of six screens to each invention disclosure:

1. Novelty signals
2. Obviousness flags
3. § 101 eligibility
4. Public disclosure / bar dates
5. Detectability
6. Strategic value

Each screen receives one of three marks, ✓, 🟡 or 🔴, along with one line of reasoning. Marcus runs `/ip-legal:invention-intake` on a disclosure and reads six marks with six short explanations. The marks come from a first-pass screen with no prior-art search behind it, and the skill leaves uncertain points flagged for a registered patent attorney or agent.